**An empty `plugin_ids` list in each client**

An empty `plugin_ids` list removes all plugins from a Bundle in the Claude Tag API, which is in beta for Claude Enterprise organizations only. Most clients write the value as `[]`:

```json
{"plugin_ids": []}
```

Go uses `[]string{}` for `PluginIDs`, Java uses `List.of()` for `pluginIds`, and the CLI takes `--plugin-id '[]'`. Omitting the field leaves the list untouched. You can't always add the cleared plugins back afterward.